Claude Models on Google Cloud (Anthropic managed) includes fast mode for Claude Opus 5.5. The offering is the Claude API as operated by Anthropic and reached through a customer's Google Cloud project. In the changelog entry that announced it, Anthropic named one model in connection with the feature, writing: "Fast mode is available for Claude Opus 5.5 there."